How your workload holds its Idira Secure Workload Access identity token (a JWT-SVID) tells you how to check its claims for Workload Identity Federation with the Claude API. A token kept in a file is the spiffe-helper setup, so run `jq` on the path in `ANTHROPIC_IDENTITY_TOKEN_FILE`. A token kept in memory is the token provider setup, so fetch one and decode it after setting `SPIFFE_ENDPOINT_SOCKET`. If Python isn't an option in that environment, a test call lets you read the claims from the Claude Console's Authentication events tab.